Having verified one specific chart, the site-reliability lead for a weather-data API wants a guarantee that GitOps syncs deploy that artifact and nothing else. The chart is the one that lets Claude Enterprise reach the team's sensor-readings MCP server, and the cluster runs a recent Argo CD.

The MCP tunnel chart can be pinned by digest on Argo CD 3.1 or later. The Application points at the registry with an `oci://` URL:

```yaml
source:
  repoURL: oci://us-docker.pkg.dev/anthropic-public-registry/charts/tunnel
  path: .
  targetRevision: <chart-digest>
```

`<chart-digest>` is replaced with the digest that was verified, and `targetRevision` keeps holding a digest afterward. A version number in that field loses the guarantee, since Argo CD then deploys whichever chart the registry serves. Releases before Argo CD 3.1 use a `chart` field that accepts only a version, so they need a different pinning method.